**The person's role when Claude Tag runs ongoing work**

Claude Tag changes what a person does once Claude is running ongoing work. Task-by-task direction gives way to setting goals and directing larger projects. The person sets the standard once, Claude handles the routine cases, and the person's review is limited to the decisions that matter.